The Adspirer Social Ads plugin, which runs Meta Ads and TikTok Ads from Claude, appears in three categories of the Claude marketplace: Marketing, APIs and Finances. Its developer tier is shown as Verified. The listing explains that label this way: "Verified plugins come from developers whose identity Anthropic has verified." The developer in this case is Adspirer.